**The `environment_id` on my Bedrock Managed Agents session is a long ARN, not a short prefixed ID like the session's own. Is something off?**

That format matches the reference example. In the sample response of the beta Get Session (Amazon Bedrock) endpoint, `GET /anthropic/v1/sessions/{session_id}`, the `environment_id` value is an ARN (Amazon Resource Name) for a `bedrock-agentcore` runtime:

```json
"environment_id": "arn:aws:bedrock-agentcore:us-east-1:111122223333:runtime/example-sandbox-a1b2c3d4e5"
```

The service portion reads `bedrock-agentcore`, the region is `us-east-1`, and the value ends in `runtime/example-sandbox-a1b2c3d4e5`. The same example gives the session itself a short ID, `sesn_011CZkZAtmR3yMPDzynEDxu7`, so the two formats appear side by side in one response.